**Q: So once the ip-legal takedown skill writes my notice, it files it with YouTube or GitHub for me, right?**

It doesn't. The takedown skill in the ip-legal plugin (anthropics/claude-for-legal) produces only the content of the DMCA notice, and you submit it yourself through the provider's own path. The skill notes that most service providers publish a preferred form or web intake for takedowns, giving YouTube's Content ID / Copyright webform, the Twitter/X copyright report and GitHub's DMCA repo as examples. To help with that handoff, the skill tells Claude to note in the output which intake path is expected for the service provider you named.